Earlier assistant turns in a Claude API conversation can carry `thinking` blocks, and they present a trade-off. Holding on to them supports reasoning continuity, while discarding them saves room in the context. A developer chooses where to land between those two goals with thinking block clearing, the beta context editing strategy whose type is `clear_thinking_20251015`.